Rollback code is taking shape in a brewery group's back-office app. The app sends a cost center and a team name for a claude.ai project together, and the developer fears that a rejected cost center could leave the team name applied by itself.

That half-finished state doesn't arise within a single request. With Claude Enterprise project tags, whose Admin API is in beta for eligible organizations, an update either applies in full or changes nothing. If the API refuses any one of the tags, the project keeps exactly the tags it had.

```python
import anthropic

client = anthropic.Anthropic()

client.beta.organization.apps.projects.tags.update(
    "claude_proj_01KGp4eZNug9ri4kE35RSppq",
    tags={"cost_code": "CC-2075", "team": "people"},
)
```

Suppose the tag key `cost_code` takes only the values on its list and `CC-2075` isn't there. This Python call then leaves `team` untouched as well. The developer can drop the rollback, add the missing value to the list, and send both tags again.